How does the beta Claude SDK tool runner, which normally appends each tool-call turn for you, learn that your code has taken charge of the history? It goes by which method you call within the loop. Python code signals it by appending messages:

```python
runner.append_messages(message, tool_response)
```

Here `message` is Claude's yielded response and `tool_response` is its tool result. TypeScript code can look up the present request settings through `runner.params`, and it gives the signal by either pushing messages or replacing parameters. The names to remember are `append_messages()` for Python, and `pushMessages()` or `setMessagesParams()` for TypeScript.